Requests for one feature reached a team lead through a chat message, a meeting and an issue, and she wants each one labelled by where it came from and kept together. In a plan page made with the html-plan plugin (anthropics/claude-plugins-community), each request is a `doc-quote` block, and its `via` attribute names the channel. It takes one of seven values: `prompt`, `slack`, `github`, `doc`, `email`, `meeting` or `transcript`.

The example in the html-plan blocks reference gathers the quotes inside a `<details class="thread">` element whose `<summary>` begins with "Why":

```html
<details class="thread"><summary>Why · 2 requests</summary>
  <doc-quote via="prompt" from="the user">add send later to the composer… it must never go out early</doc-quote>
  <doc-quote via="github" from="dana" at="2026-03-02" href="https://…">…</doc-quote>
</details>
```

Her three requests would use `via="slack"`, `via="meeting"` and `via="github"`.